After a merger, a sports ticketing company finds its Claude calls spread across clouds. One team uses Amazon Bedrock, another uses Microsoft Foundry, and the prototypes call Anthropic directly. The architect wants Claude to choose its own reasoning depth per request everywhere, without relying on a preview feature.

Adaptive thinking, in which Claude determines for each request whether to think and how much, is stable on all three. The full set of platforms where it is stable is:

- Claude API
- Amazon Bedrock, including bedrock-runtime
- Claude Platform on AWS
- Claude Models on Google Cloud, both Anthropic managed and Google managed
- Microsoft Foundry

The feature is turned on by setting `thinking` to `{"type": "adaptive"}` with a supported model such as `claude-opus-5-6`. It is eligible for zero data retention (ZDR), although restrictions apply to Covered Models.